**Is thinking across tool calls beta, or limited to the Claude API?**

*We deploy through a cloud provider, and I was under the impression that agents which think between tool calls only worked on Anthropic's own API. True? And what's its ZDR status?*

It isn't limited to the Claude API. Thinking across tool calls, where Claude reasons between calls in a tool loop, has stable status on each of these platforms:

- Claude API
- Amazon Bedrock
- Amazon Bedrock (bedrock-runtime)
- Claude Platform on AWS
- Claude Models on Google Cloud (Anthropic managed)
- Claude Models on Google Cloud (Google managed)
- Microsoft Foundry

None of these is marked beta. On ZDR (zero data retention), the feature is eligible, with the condition that restrictions apply to Covered Models.